An advisor-only roster is a valid `multiagent` configuration in Claude Managed Agents (beta header `managed-agents-2026-04-01`). The roster is the `multiagent.agents` list, and the advisor is a more capable model that the working model can consult during a turn. When the advisor entry is the only item in the list, the agent consults that model and spawns no subagents. In the Python SDK:

```python
multiagent={
    "type": "coordinator",
    "agents": [{"type": "advisor", "model": "claude-opus-5-5"}],
}
```